**Which settings to copy for each division**

A toy manufacturer with Claude Enterprise runs one Claude organization per division. Its developer writes a setup template to repeat for each one and wants to know which lines belong in a separate, company-wide document.

The dividing line is the parent organization, which a company with Claude Enterprise normally has and which holds its linked Claude Console and Claude Enterprise organizations. Three items sit at that level:

1. **Single sign-on** is set up on the parent for all linked organizations.
2. **Some features, such as the Compliance API,** are turned on once for the parent and apply to every linked organization.
3. **Groups**, which connect Claude Enterprise members to custom roles, belong to the parent.

He moves these three lines to the company-wide document. The second item covers only some features, so he doesn't assume that every setting works this way.